An organization policy can hide Anthropic-managed environments, and on 2026-07-14 one more part of Claude Desktop was made to follow it. In third-party (3P) deployments running v1.21459.0, the control for choosing an environment in projects began honoring the policy. That control is the projects environment picker.